**Where the standard for serving skills over MCP lives**

A developer who wants to deliver Agent Skills from a Model Context Protocol (MCP) server has an official specification to follow. The Skills Over MCP Working Group maintains it, the text sits in the GitHub repository modelcontextprotocol/ext-skills, and SEP-2640 is Final. A final specification does not mean that every SDK or host application handles it yet, because that support is still being built. The extension in question is the MCP Skills extension, identified as `io.modelcontextprotocol/skills`.